The `/mnt/memory/` directory holds the memory stores mounted for an agent in Claude Managed Agents (beta), and it stays usable in a `limited` cloud sandbox. The agent can read and write files in those stores as each store's access mode allows. The sandbox's memory store restrictions, such as the 403 on creating or deleting memories, apply only to Claude API calls.